**`failIfUnavailable` in the `sandbox` option**

`failIfUnavailable` belongs to the `sandbox` option of the Claude Agent SDK for TypeScript. Version 0.2.91 changed its default to `true` whenever `enabled: true` is passed. With that default, `query()` emits an error result and exits if sandbox dependencies are missing, where it previously ran unsandboxed without saying so. Graceful degradation remains available by setting the field explicitly:

```ts
sandbox: { enabled: true, failIfUnavailable: false }
```